**Q: I added COOP/COEP headers to the HTML response of my Zoom Meeting SDK Web app. My understanding is that I need to check the script and WASM responses as well. Correct?**

Correct. The debug checklist in the partner-built Zoom plugin for Claude, from its Meeting SDK Web reference on SharedArrayBuffer and gallery view, says to verify that the required headers are present on all relevant responses, and it names HTML, JS and WASM. Checking the HTML document alone leaves two of those three unverified. The COOP/COEP headers are what allow `crossOriginIsolated` to become true, so pair this with the checklist's other test: in the DevTools console, `window.crossOriginIsolated` should be `true` for features that depend on SharedArrayBuffer.